# Worked example: four corrections in one Claude Code session

A developer runs Claude Code in a self-hosted environment and asks Claude to address the review comments on a pull request. Four messages appear along the way.

**Getting into the repository.** The developer wants the work done in a git worktree, a separate working directory for the same repository. Claude Code answers:

```text
No worktree was made or entered, because this session didn't start with the repository at <path>
```

In a self-hosted environment there are two ways forward. Asking Claude to `cd` to the repository lets it work without a worktree. Since the developer wants one, they ask Claude to run `git worktree add` and `cd` to the new worktree.

**Losing a subagent.** Claude had delegated part of the task to a subagent, a separate helper agent, and `saved conversation has changed` appears about it. The developer could request a new subagent that isn't a fork, but chooses the other remedy and asks Claude to finish the task itself.

**Stopping a process.** A `pkill` command returns a message containing `is systemd --user`. The same text can come from `kill`. The developer asks Claude to use the process ID of the process they actually want to stop.

**Replying to the review.** Claude Code reports `a thread ID in this reply belongs to another repository's pull request`. The reply carries the ID of a review thread from a different repository, so the developer asks Claude to look up the review thread's ID again.